**The 0.025x cache read multiplier**

The 0.025x multiplier is the ratio of the prompt cache read price to the base input price on Claude Fable 5.1 and Claude Mythos 5.1. At their September 1, 2026 launch, both models cost $10 / $50 USD per million tokens (MTok), unchanged from Claude Fable 5. Multiplying the $10 base input price by 0.025 gives $0.25 USD per million tokens read from the cache. Cache write prices did not change. The multiplier belongs to these two models, since cache read pricing differs from model to model.